**I thought 128K was a hard ceiling on Claude Sonnet 5 output. A teammate says they got more. How?**

The 128K figure is the limit for the synchronous Messages API. On the Message Batches API, Claude Sonnet 5 can produce up to 300k output tokens if you send this beta header:

```
output-300k-2026-03-24
```

Both conditions matter: the request has to go through the Message Batches API, and it has to carry the header, since the higher limit is a beta feature. The same header raises batch output to 300k tokens on Claude Opus 5.5, Claude Opus 5, Claude Sonnet 5.5, Claude Haiku 5.5, Claude Opus 4.8, Claude Opus 4.7, Claude Opus 4.6 and Claude Sonnet 4.6.